# Worked example: reading a Create Agent response

Suppose an application creates a coding agent on `claude-opus-5-5` through Claude Managed Agents. It calls `POST /v1/agents` and puts `managed-agents-2026-04-01` in the `anthropic-beta` header, because the endpoint is in beta. An excerpt of the returned `BetaManagedAgentsAgent` object, with a placeholder ID, could look like this:

```json
{
  "type": "agent",
  "id": "<agent id>",
  "name": "refactor-helper",
  "model": {
    "id": "claude-opus-5-5",
    "effort": {"type": "xhigh"},
    "speed": "standard"
  },
  "multiagent": null
}
```

The complete object also carries `description`, `system`, `tools`, `skills`, `mcp_servers`, `metadata`, `execution_identity`, `created_at` and `archived_at`.

Start with `model`. It is a configuration object in which `id` identifies the model and `effort`, `speed` and `inference_geo` are settings. Here the effort level is `xhigh`, one of `low`, `medium`, `high`, `xhigh` and `max`, which set how hard Claude works per inference call. Had the request left effort out, the field would still appear, filled with the per-model default when the agent was saved.

Next, `multiagent` is null, so this agent is single-threaded. An orchestrating agent would show an object of `type: "coordinator"` or `type: "multiagent_20261001"` instead.

The `tools` array, omitted from the excerpt, can hold three kinds of item: the agent toolset, MCP toolsets and custom tools. The agent toolset has `type: "agent_toolset_20260401"` and a `configs` array with entries for tools such as `bash`, `edit`, `read` and `write`. Every entry states its `type`, its `name`, a boolean `enabled` and a `permission_policy` of always allow, always ask or auto.